**I'm new to this. The Claude Console wants an "issuer URL" for my kubeadm cluster, and I have no idea where that lives. How do I look it up?**

Ask the cluster. For Workload Identity Federation (WIF) with the Claude API, the issuer of a self-managed cluster's pod tokens is its API server, and the URL appears in the cluster's OIDC discovery document:

```bash
kubectl get --raw /.well-known/openid-configuration | jq -r .issuer
```

One prerequisite applies: the API server needs the `--service-account-issuer` flag configured. Most Kubernetes distributions set that flag by default. On kubeadm the value is typically `https://kubernetes.default.svc.cluster.local`. If the API server configuration is out of your reach, your platform team can confirm the value for you.